OFAC Recent Actions, at `https://ofac.treasury.gov/recent-actions`, covers sanctions designations, general licenses and FAQs. The Regulatory Source Catalog for the reg-feed-watcher skill in Anthropic's regulatory-legal plugin flags it with a ⚠️ warning, because its RSS feed was retired on January 31, 2025. Email is the supported push channel, with subscriptions through GovDelivery at `service.govdelivery.com/service/multi_subscribe.html?code=USTREAS`. The page itself also has a browsable list. The catalog's URLs were verified as of May 2026.